Next Token Prediction, as taught in the Claude Academy course "AI capabilities and limitations", is the core generative mechanism of large language models: every answer is built one token at a time by predicting what should come next. The course uses it to explain why such models are excellent on well-worn paths like summarizing or reformatting. It also explains how they can produce statements that sound true but aren't, such as a citation invented with full confidence.